**Q: I added a domain with `registerCommandNetworkLists` in Anthropic Sandbox Runtime, then called `getConfig()` and couldn't find it anywhere. Did the registration fail?**

Its absence there is expected. A per-command allow list entry, meaning a host permitted for one invocation only, never enters the `network.*` configuration of Anthropic Sandbox Runtime (srt). Neither `getConfig()` nor `getNetworkRestrictionConfig()` shows it. The default `injectHosts` scope of a masked credential, which is `network.allowedDomains`, does not grow either.

A host allowed this way still goes through the resolved-address check when it is dialed. That check is the step in which the proxy resolves a hostname and drops addresses in a denied set. Putting an IP literal in a per-command list adds no exemption from it.